Looking at the saved map data, a data analyst sees values like 0.07 and 0.16 and wonders whether they are meters, and why a shape he remembers from the drawing is missing. In Anthropic's claude-for-manufacturing plugin, the floor layout stores machines in one pipe table, with one row per labelled shape on the drawing. All eight columns are required:

```
| Label | Asset | Asset name | Box | Zone | Read | Status | Confirmed at |
|---|---|---|---|---|---|---|---|
| Mazak QT250 | MAZAK-QT-01 | Mazak QT250 | 0.07,0.16,0.16,0.22 | Cell A | clear | confirmed | 2026-11-10 |
```

The numbers are not physical units. Positions, including `Box` as `x,y,w,h`, are normalized 0 to 1 on the drawing, with the origin at top left. As for the missing shape, unlabeled shapes that the person said are not machines get no row.